**Sketching a container-per-session design for Claude Managed Agents with the `ant` CLI. What runs on the host and what runs in the container?**

The CLI has one command for each side of a self-hosted environment. On the host, `ant beta:worker poll` with `--on-work <script>` calls your script once per work item, and that script can start a fresh container for the session. Inside the container, the entrypoint is:

```sh
ant beta:worker run --workdir <dir>
```

There is one exception. The CLI worker does not mount memory stores, so a session that needs them uses the SDK worker, `EnvironmentWorker.handle_item()`, as the container's entrypoint in place of `ant beta:worker run`. The host side keeps `ant beta:worker poll --on-work` in both designs.